Consistent data in every document, less total generation time, optimized token usage and scalability to many report types: a developer who wants these four results from automated reporting with Claude can chain Skills together. They are the benefits that the Claude Cookbook's financial applications notebook, published October 15, 2025, credits to its pipeline approach, in which the `xlsx`, `pptx` and `pdf` Skills run in sequence to build a complete reporting suite.